**How to report a harmful Claude output to Anthropic**

Use these steps when Claude has produced content that you believe is dangerous and you want Anthropic to know about it.

1. **Check that the finding is a model safety issue.** Harmful outputs are one kind of model safety issue. A clear case is content from Claude that could meaningfully assist a cyber, biological, or chemical threat. Output of that sort should be reported.

2. **Go to the right program.** Model safety issues in Claude are reported through Anthropic's Model Safety Disclosure Program. HackerOne hosts the program, so your submission is made there.

3. **Read the program policy before submitting.** It covers three things that shape your report: the program's scope, the reporting guidelines, and what a report should include. Compare your finding against the scope, and compare your draft against the guidelines and the expected contents.

4. **Submit the report through the program on HackerOne.** Do this after the policy review in step 3, since Anthropic asks reporters to read the policy first.

**Payment**

Do not expect money for the report. The Model Safety Disclosure Program is a disclosure program rather than a bug bounty, which is an arrangement that pays people for their findings. It offers no monetary rewards, and that includes reports about outputs that could assist cyber, biological, or chemical threats.